A web developer suspects that a client's new site is slow and hard for search engines to crawl, and he has no interest in a full marketing review. The `/seo-audit` skill in Anthropic's Marketing plugin (anthropics/knowledge-work-plugins) lets him pick one of five audit types. The technical SEO check fits his case, since it covers crawlability, speed, structured data and infrastructure issues. The other four are a full site audit, an end-to-end review covering every part of the process; keyword research, which identifies keyword opportunities for a topic or domain; content gap analysis, which finds topics competitors rank for that the user doesn't; and competitor SEO comparison, which is head-to-head benchmarking against specific competitors. He should name the technical check explicitly, because the skill defaults to a full site audit when no type is specified.